Product manuals for a power-tool maker come out of a homemade chain: an expensive model writes an outline, then a cheap model fills in forty pages. When the cheap model meets a tricky safety chapter halfway through, nobody is left to ask, because the planning call ended long ago.

The Claude API's advisor tool (beta, server-side) fits this job. A faster, lower-cost executor model, the request's top-level `model`, generates most of the tokens. A higher-intelligence advisor model, named inside the tool definition, provides strategic guidance mid-generation, so planning help can arrive while the manual is being written.

```json
{
  "model": "claude-haiku-5-5",
  "tools": [
    {"type": "advisor_20260301", "name": "advisor", "model": "claude-opus-5-5"}
  ]
}
```

The fragment shows only the two relevant request fields. The advisor must be at least as capable as the executor, and an invalid pairing returns `400 invalid_request_error`.